**Is there a `com.anthropic.tools` package for tool use in Java?**

*I expected everything tool-related to be grouped together and can't find where.*

Tool types in the Claude API Java SDK sit with the message types of the endpoint they serve. For non-beta tool use through `client.messages()`, look in `com.anthropic.models.messages`. It contains the block types `ToolUseBlockParam` and `ToolResultBlockParam`, plus the `Tool*` classes such as `ToolTextEditor20250728` and `ToolBash20250124`.

```java
import com.anthropic.models.messages.ToolBash20250124;
import com.anthropic.models.messages.ToolResultBlockParam;
import com.anthropic.models.messages.ToolTextEditor20250728;
import com.anthropic.models.messages.ToolUseBlockParam;
```

Calls through `client.beta().messages()` have their own tool classes. Those are named `BetaTool*`, and you import them from `com.anthropic.models.beta.messages`.